**Q: I'm about to sign in to the Claude Console and I have two addresses, a personal one that I use for my Claude Max account and another that I barely touch. Does Anthropic suggest one over the other?**

Use the personal one. Anthropic recommends signing in to the Claude Console with the same email address that you use for your Claude account. That is allowed for a Claude account on any plan: free, Pro, Max, Team, or Enterprise. The Console account, which is for accessing the Claude API, still operates independently of your Claude account. Since you are on Max, note that Max and Team plans include monthly Claude API credits, claimed by linking a Claude Console organization to the plan.